To stop a model change in Claude Code, or to require confirmation before it takes effect, a user or an organization can configure a PreModelSwitch hook. The check has a gap worth knowing about. When the hook comes from a managed plugin and that plugin or its hooks fail to load, the hook never runs and the change it would have blocked can proceed. Blocking power remains with any other PreModelSwitch hooks that loaded successfully.